# Glossary of advisor terms on Claude Platform

**Advisor.** A higher-intelligence model that a faster, lower-cost model consults mid-generation for a plan or a course correction. The feature is in beta and works on select models only. It is offered in three places: the Claude API, Claude Platform on AWS, and Claude Models on Google Cloud (Anthropic managed).

**Executor.** The model that carries out the task and continues after receiving the advice.

**`advisor_20260301`.** The tool type that gives a Messages API request an advisor. The tool definition names the advisor model and goes in the request's `tools`.

**`advisor_tool_result`.** The block that carries advice in a Messages API response. Claude Managed Agents doesn't deliver advice in this form.

**`multiagent` block.** The part of a Claude Managed Agents agent where the advisor is configured, since there it belongs to the agent and is not a tool definition. The setting is `"advisor": {"type": "enabled", "model": ...}`, where `model` names the advisor.

**Primary thread.** The thread in a Managed Agents session that can consult the advisor model in the middle of a turn.

**Thread events.** The form that advice takes in Managed Agents. They arrive on the session's event stream.

**`max_uses`, `max_tokens` and `caching`.** Options that only the Messages API advisor tool accepts. The Managed Agents `advisor` setting takes none of the three.

Read together, the entries form two routes. On the Messages API, a tool definition goes in and result blocks come back in the response. On Managed Agents, an agent setting goes in and events come out on the stream.